**New to this: does Claude Code have its own special variables for sending telemetry, or can I reuse the normal OpenTelemetry ones?**

You can reuse them. Claude Code supports these standard OpenTelemetry exporter variables:

- `OTEL_METRICS_EXPORTER`
- `OTEL_LOGS_EXPORTER`
- `OTEL_EXPORTER_OTLP_ENDPOINT`
- `OTEL_EXPORTER_OTLP_PROTOCOL`
- `OTEL_EXPORTER_OTLP_HEADERS`
- `OTEL_METRIC_EXPORT_INTERVAL`
- `OTEL_RESOURCE_ATTRIBUTES`

Their signal-specific variants are supported too. Placement differs among them. Variables that turn on export or pick its destination, along with Claude Code's own `CLAUDE_CODE_ENABLE_TELEMETRY`, belong in your shell, user settings, or managed settings, because project and local settings are ignored for them apart from off values. `OTEL_RESOURCE_ATTRIBUTES` and `OTEL_METRIC_EXPORT_INTERVAL` also work from project and local settings.